**True or false? Five claims about fixing preserved-thinking breaks**

The claims concern Claude API harnesses on models with preserved thinking, including Claude Fable 5.1 and Opus 5.5+, where editing earlier history invalidates later `thinking` blocks. The *pair diff* is what `prefix_diff.py` prints for the first-break pair (the two requests between which a conversation's history first changed), and each printed *attribution line* is one edit.

**1. "A break at turn 30 costs about as much as a break at turn 2."** False. Early breaks lose more blocks, and priority follows turns of reasoning lost. A cause hitting all conversations at turn 2 outranks one hitting a tenth of them at turn 30.

**2. "A cause's score is the number of conversations it broke."** False. The score is the sum of `distinct_dropped_blocks` across the conversations whose first-break diagnosis carried that pattern. Both values appear in the replay probe's per-conversation summary. Three conversations that lost 14, 9 and 6 blocks give a score of 29.

**3. "An individual fix is proven by its line leaving the pair diff."** True. The fix is correct when that attribution line disappears, and a diff whose line goes to MATCH is kept.

**4. "If the pair diff is unchanged, the diagnosis must be wrong."** False. That is one possibility. The other is that the slice of test conversations never reached the code path, in which case the slice gets extended and the claim about the fix does not.

**5. "A cleared line settles the matter even when quality shifts."** False. When a quality eval exists and the change is one of the behavior-affecting kinds, the eval runs again after the fix. If the eval moves, the diff is recorded and reverted, except when it was made for safety.